In Claude Managed Agents, `web_search` and `web_fetch` are two of the built-in tools in the prebuilt toolset `agent_toolset_20260401`. The first searches the web for information and the second retrieves content from a URL. Both execute on Anthropic's servers whichever environment type the session uses. A `cloud` environment and a `self_hosted` environment are alike in this respect: choosing one over the other does not move the web tools to a different machine.